For a wind-farm operator's turbine-report agent, the data vendor supplies a command-line client that looks for its key in a shell variable. The developer's stopgap is to type the key into the first user message, where it persists in the session's event history.

Claude Managed Agents has a vault credential type for this case, `environment_variable`. It suits CLIs, SDKs and direct `curl` calls run from the `bash` tool. Set `secret_name` to the variable the client reads and supply the key as `secret_value`. The sandbox gets an opaque placeholder, which is swapped for the real key as requests leave for the allowed hosts.

Two limits apply. The client must send the secret verbatim in the request headers or body. Self-hosted sandboxes also do not support this type yet; there, register a custom tool, so that your own application, which holds the key, makes the call.